An environment key won't authenticate a worker on the Google Cloud platform that Anthropic operates; Google Cloud credentials do that job. The same worker also runs sessions that have no access to memory stores, so an agent relying on a memory store can't be placed on it. Both rules belong to self-hosted sandboxes, a beta feature of Claude Models on Google Cloud (Anthropic managed).